When a person has a specific input, format or timing in mind, one extra line in the message is enough to direct Claude Duet, the proactive agent in research preview. "Do this every Friday afternoon" makes the work recur, though a scheduled task may act without checking in first. Asking for a one-page summary to forward sets the shape of the result. Pointing to last month's report in Drive as the template tells Claude Duet where to look and which app to use.